**MCPB for simple installs without cloud setup**

MCPB, short for MCP Bundle, is the `.mcpb` archive format that Claude Desktop uses to install a local MCP server. It is the better fit than a remote connector, which is hosted on the developer's servers, when you need a one-click install with a bundled Node.js runtime and no dependencies to manage. It is also the better fit when you want no cloud infrastructure, no VPN configuration, and no firewall rules.